Finding, checking, booking and releasing a desk through Claude each have a matching tool name. For finding available desks there is `graphql-mcp-server-find-available-desks`, and for checking availability there is `graphql-mcp-server-check-desk-availability`. Booking corresponds to `graphql-mcp-server-book-desk`, while ending or cancelling a reservation corresponds to `graphql-mcp-server-end-or-cancel-desk-reservation`. The shared prefix `graphql-mcp-server-` is the naming pattern for tools in Robin (Workplace), Claude's integration with the Robin workplace platform.